**Stopping a personal plugin from withholding an organization's tools**

A plugin that a person installs in Claude Code cannot keep from a model a tool that it could not take off the tool pool. The sec-default mod ensures this at `tool.offer` by skipping the user tier for tools provided from `prepend` or `append`, tools of plugins that policy seats or turns on (even in the `user` tier), tools of servers that policy names or delivers (a person-configured `allowedMcpServers` entry counts), and all `mcp__` tools when the server file is unreadable. One gap remains: built-in tools pass, so they can be withheld even inside an organization's agent.